# Decision guide: what to do when a Managed Agents session goes idle

A session in Claude Managed Agents (beta) emits a `session.status_idle` event when the agent has stopped and is waiting for input. The right response depends on `stop_reason.type`, which takes one of three values.

**If the type is `end_turn`,** the agent completed its turn or was interrupted by you. Send a `user.message` event whenever more work is ready. With the Python SDK:

```python
client.beta.sessions.events.send(
    session.id,
    events=[
        {
            "type": "user.message",
            "content": [{"type": "text", "text": "Summarize the repo README"}],
        },
    ],
)
```

**If the type is `requires_action`,** at least one tool call needs an answer from you, and the session has nothing else to do. The call might be a custom tool, which your own system runs, or a request for confirmation. Read `stop_reason.event_ids` for the calls still waiting. The session continues after every blocking call is resolved.

**If the type is `budget_reached`,** the session's tracked list cost has reached its budget. Events are the wrong tool here, because none that you send, `user.message` included, resumes the session. You have two options: change the budget to a value above the list cost already consumed, or remove the budget. Budget amounts are in cents, so "500" is $5. After either change, the work that the budget paused resumes automatically.

Sessions with workflow runs give a signal on resuming from a budget pause: one `workflow_run.status_running` event for each run that the budget paused. A run paused by an interrupt is different and stays paused after the budget changes.